**Someone told me Anthropic's BDRs use Claude to find customers already using the product who have no deal open yet. Is that real?**

It is. John Albert, a business development rep (BDR) at Anthropic, calls it an "undiscovered usage" prompt and names it one of his favorite workflows in his August 7, 2026 article. The prompt looks across an account executive's (AE's) full book and finds account-level usage signals where no sales opportunity exists yet. Albert says this is often a great signal to begin reaching out. His team also uses Claude for ad-hoc requests from AEs. If an AE is curious about usage trends for a top account, for example, a prompt can produce a dashboard highlighting the relevant trends.